Growers in an apple co-operative sign in through one identity provider and the office staff through another. Both groups need the harvest-planning agent, which runs on a self-hosted Claude Managed Agents server, and the developer wants the logs to show which provider a caller came through.

`auth.issuers` lists the OpenID Connect issuers whose tokens the server accepts. It has no default and goes only in the settings file. Add one entry per provider:

```yaml
auth:
  issuers:
    - name: growers
      issuer_url: https://id.growers.example
      audiences: [harvest-agents]
      roles:
        - group: members
          role: user
    - name: office
      issuer_url: https://login.office.example
      audiences: [harvest-agents]
      roles:
        - group: it
          role: admin
```

`name`, `issuer_url`, and `audiences` are required, along with `roles`, `default_role`, or both. Write `issuer_url` exactly as it appears in the tokens' `iss` claim. The `name` labels the issuer in log lines, and the server records it as part of each resource's creator.